**If we call Claude Fable 5.2 through a cloud provider, do we skip the 30-day retention rule? And if we don't, who ends up holding the data?**

Changing platforms doesn't remove the rule. Claude Fable 5.2 is a Covered Model, one that requires 30-day retention unless your organization qualifies for zero data retention, and the requirement applies wherever Covered Models are offered. What varies is where the retained data lives. On the Claude API, including Claude Platform on AWS, Anthropic handles it. On Amazon Bedrock and Google Cloud's Agent Platform, it stays within your cloud provider's environment, and you follow that platform's own documentation for enablement steps. Note that the two AWS options differ on this point.